**A conversation during onboarding: Okta apps, a home-built cluster, and where the WIF settings live**

A new platform engineer sat down with a teammate to sort out how two systems would sign in to the Claude API.

*New engineer:* The billing export job is registered as a service application in Okta. Can it use that identity?

*Teammate:* Yes. Workload Identity Federation, or WIF, is how a workload authenticates to the Claude API with a token from our identity provider, and Okta service application identities can be federated that way.

*New engineer:* The other system is the ranking service on the Kubernetes cluster we run ourselves. There is no SPIRE on it.

*Teammate:* Then use WIF's Kubernetes option. It is aimed at self-managed clusters like ours, and the pod authenticates with a projected service account token.

*New engineer:* I saw environment variables in one of our Go services. What are they?

*Teammate:* That service is on the SPIFFE path. It passes a token-fetching function and four IDs to the Go SDK:

```go
client := anthropic.NewClient(
	option.WithFederationTokenProvider(fetchJWTSVID, option.FederationOptions{
		FederationRuleID: os.Getenv("ANTHROPIC_FEDERATION_RULE_ID"),
		OrganizationID:   os.Getenv("ANTHROPIC_ORGANIZATION_ID"),
		ServiceAccountID: os.Getenv("ANTHROPIC_SERVICE_ACCOUNT_ID"),
		WorkspaceID:      os.Getenv("ANTHROPIC_WORKSPACE_ID"),
	}),
)
```

Here `fetchJWTSVID` returns a JWT-SVID, the signed token that SPIRE issues through the SPIFFE Workload API. Neither of your two systems would fetch one, since their identities come from Okta and from Kubernetes.

*New engineer:* How do I learn which settings exist, and what gets rejected?

*Teammate:* Setting up WIF involves environment variables and profile configuration. WIF also has validation rules and errors of its own. All four are specified in the WIF reference, so check your setup against it before the first exchange.